The Model Context Protocol (MCP) module of the Claude Academy course "Claude with Google Cloud's Vertex AI" is the seventh in the course. Its lessons are Introducing MCP, MCP clients, Project setup, Defining tools with MCP, The server inspector, Implementing a client, Defining resources, Accessing resources, Defining prompts, Prompts in the client and MCP review. The Quiz on Model Context Protocol comes last.